**Q: What's the starting assumption about supervisor review when setting up a clinic guide in the legal-clinic plugin?**

The default is that everything client-facing needs review. In the review-gates step of `/legal-clinic:build-guide`, part of the legal-clinic plugin in anthropics/claude-for-legal, Claude asks the supervising attorney: "Which work product needs your review before it goes to a client? Which can students send directly? Default: everything client-facing needs review." A review gate is the rule that decides whether a given type of work product routes to the supervisor. Claude presents the options as a table of work product and gates for the supervisor to fill in.